The Identifier Alias Reference in the S&P Global funding-digest skill's `sector-seeds.md` is a table for well-known brands whose names differ from S&P Global's legal entity names. Each row gives a brand, a legal name and a `company_id`:

| Brand Name | S&P Global Legal Name | company_id |
|---|---|---|
| Together AI | Together Computer, Inc. | C_1860042219 |
| Character.ai | Character Technologies, Inc. | C_1829047235 |
| Runway ML | Runway AI, Inc. | C_633706980 |
| Adept AI | Adept AI Labs Inc. | C_1780739313 |
| xAI | X.AI LLC | C_1863863313 |